**Q: Our team reads a lot of filings and likes to follow calls as they happen. If we added Quartr to Claude, what tools would we see for documents and transcripts?**

The Quartr plugin in the Claude marketplace lists five tools in this area. Four are named for documents: `list_documents`, `read_document`, `search_documents` and `get_document_summary`. The fifth, `read_live_transcript`, is named for live transcripts. They line up with content that Quartr says it provides, which includes filings, reports, slide presentations, live and historical earnings calls, and transcripts with speaker identification. The listing shows these five as names only and does not spell out their inputs.